**Q: So the cleanup function in the Zoom plugin's Recording Download Pipeline leaves recordings in Zoom for a week after archiving before it removes them. Did I get that right?**

Yes. In this example from the partner-built Zoom plugin (anthropics/knowledge-work-plugins), `cleanupOldRecordings` queries the database for recordings archived more than 7 days ago that still have `deleted_from_zoom: false`. For each match it calls `deleteZoomRecording`, the function that sends Zoom the DELETE request for a meeting's recordings, and then sets `deleted_from_zoom: true` on the record.

```javascript
async function cleanupOldRecordings() {
  const archivedRecordings = await db.recordings.findAll({
    where: {
      archived_at: { $lt: new Date(Date.now() - 7 * 24 * 60 * 60 * 1000) },
      deleted_from_zoom: false
    }
  });

  for (const recording of archivedRecordings) {
    await deleteZoomRecording(recording.meeting_uuid);
    await db.recordings.update(
      { deleted_from_zoom: true },
      { where: { meeting_uuid: recording.meeting_uuid }}
    );
  }
}
```